**How much to put in `plugin.json`**

A Claude Code plugin with a standard layout can leave component paths out of its manifest, since Claude Code finds components in the default directories automatically. Custom paths are worth adding only where they are needed, and configuration written inline in `plugin.json` is best reserved for simple cases. Together these three recommendations keep the file lean, and the plugin-structure skill in Anthropic's plugin-dev plugin groups them under the label "Minimal manifest".